Before spending eval budget across many Claude configurations, a team migrating off an older model wants to know whether its workload is ordinary or frontier-hard. The answer settles whether the upgrade acts on cost or on quality, and a single bounded probe supplies it. Take the highest new-generation model tier whose cost is plausible for the app, run it at low effort, and compare the score with the minimum quality committed to in advance. In the model × effort walk, which searches tier and effort pairings for the cheapest one that passes, that configuration is called the entry cell.